A team has a nightly inventory-report job running as a scheduled deployment and now adds a "run it now" button that opens a session on demand. They copy the deployment's opening events across, including a `system.message`, and the request is rejected.

In Claude Managed Agents, both scheduled deployments and sessions have an `initial_events` array, but their rules differ. A session's `initial_events`, the events sent along with the create call, accepts only two types: `user.message` and `user.define_outcome`. It does not accept `system.message`, although a scheduled deployment's list does. The session list is also capped at 50 events.

The button's request needs the `system.message` removed. A system prompt is set in the agent's `system` field, and a single session can override it by passing `agent` in the `{type: "agent_with_overrides", id, version?, ...}` form.